# Worked Example: A Host Loads a Skill from a URI

This walkthrough follows a host application connected to a Model Context Protocol (MCP) server that declares the Skills Extension, as designed in SEP-2640 (created 2026-04-23). The extension serves Agent Skills, which are directories of workflow instructions, over MCP's existing Resources primitive. A user supplies this address:

```
skill://acme/billing/refunds/SKILL.md
```

**Step 1: fetch the entry.** The host called `skills/list` earlier, and `refunds` was not among the results. It now calls `skills/get` with the URI. That method returns the entry for a single skill whether or not the skill appeared in the listing, so the omission does not block the lookup.

**Step 2: read the instructions.** `SKILL.md`, like every file in the skill directory, is an MCP resource, so the host reads it directly by URI.

**Step 3: find supporting files.** Suppose the instructions mention an `examples` folder. If the server offers `resources/directory/read`, the agent can use it on the skill's root directory:

```
skill://acme/billing/refunds
```

The result lists that directory's direct children. To see what `examples` contains, the agent reads that directory in turn, which keeps navigation scoped to one level per call. The method is optional, so the host has to cope with servers that do not provide it.

**Step 4: interpret the content over time.** The host parses the skill according to the Agent Skills specification. Should that specification later change in a backwards incompatible way, the host, as a client, MUST honor any compatibility mechanisms the specification supplies. It SHOULD also go on supporting the earlier form, the one under which `refunds` was written in this example.